"Which of your requests are internal?" is what a platform asks an eligible customer who wants Enterprise Frontier Safeguards (EFS) and who passes Claude on to their own customers. The answer matters because onboarding can't extend EFS to anything beyond that customer's in-house traffic. Requests the customer names as internal are routed to an EFS-enabled workspace, and they travel under a dedicated user profile, one that was set up during onboarding solely for internal use.